**The grant signing key after a leak**

The signing key is what a self-hosted Claude Managed Agents server uses to sign workload authorization grants (beta), and whoever holds it can sign as any agent. If it leaks, follow each leak rule of the issuer setup right away, treating authorization servers as receivers. Next, have each authorization server revoke your agents' tokens. Tokens revoked this way can keep working until they expire.